`tool_choice` is one of three points that a reference answer in the Claude Cookbook's retrieval augmented generation (RAG) guide (July 2, 2024) listed for making Claude produce JSON output through tool use in the Claude API. The setup it described uses a single tool, sets `tool_choice` explicitly, and writes the tool's name and description from the model's perspective. The Claude 3.5 Sonnet judge marked a generated answer incorrect because it dealt only with schema definition, error handling and testing, and mentioned neither `tool_choice` nor the perspective.